To show only the written answer from a Claude API response, Go code walks through the returned blocks, finds out what type each one is, and prints those that carry text. The Go SDK supplies the pieces: the blocks are in `response.Content`, the concrete type comes from `block.AsAny()`, and the text case is `anthropic.TextBlock`. In this snippet, `params` is an `anthropic.MessageNewParams` value built earlier.

```go
response, err := client.Messages.New(context.Background(), params)
if err != nil {
    log.Fatal(err)
}
for _, block := range response.Content {
    switch variant := block.AsAny().(type) {
    case anthropic.TextBlock:
        fmt.Println(variant.Text)
    }
}
```